**How many tries did each Claude model get on DeepResearch Bench II? Best-of-n?**

**Answer:** It wasn't best-of-n. In Anthropic's November 3, 2026 measurement on this research-agent benchmark, each run gave a setting one attempt per task, and each setting had 3 runs. Eight settings were measured:

- Claude Sonnet 5.5 at `high` effort
- Claude Opus 5.5 at `medium`
- Claude Fable 5.1 at `low`, `medium`, and `high`
- Claude Fable 5.2 at `low`, `medium`, and `high`

All eight ran on the Messages API with adaptive thinking. The three released models (Sonnet 5.5, Opus 5.5, and Fable 5.1) had the production safety classifiers on. Fable 5.2 was run before its release, on 46 of the 50 tasks.